`setup-skill.md` is the file that Claude Code reads to guide setup of the claude-quickstarts OpenShell demo for Claude Managed Agents. It has ten steps, running from the host check to a policy for the user's own agent, and each step lists the output to expect. It also holds a table of where NVIDIA OpenShell documents every policy field. The walkthrough is started from the demo's directory:

```sh
cd managed-agents/self-hosted-sandboxes/openshell
claude "help me set up and run this self-hosted sandbox demo"
```